Compilation stops at `IO.println` when the developer of a running-club results site, working on Java 17, pastes in Anthropic's Java sample for calling Claude. He suspects that the library is too new for his machine.

The Anthropic Java SDK supports Java 8 and later, so the library is fine. Anthropic writes its Java examples as JDK 25 compact source files, a style with a bare `void main()` entry point and `IO.println()` for output. Two edits adapt an example to an earlier JDK: change `IO.println(...)` to `System.out.println(...)`, and move the body into `public static void main(String[] args)` within a class. The API calls stay as they are. With imports omitted:

```java
public class RaceRecap {
    public static void main(String[] args) {
        AnthropicClient client = AnthropicOkHttpClient.fromEnv();
        MessageCreateParams params = MessageCreateParams.builder()
            .maxTokens(1024L)
            .addUserMessage("Hello, Claude")
            .model(Model.CLAUDE_OPUS_5_6)
            .build();
        Message message = client.messages().create(params);
        message.content().forEach(contentBlock ->
            contentBlock.text().ifPresent(textBlock -> System.out.println(textBlock.text())));
    }
}
```